**Design note: keeping a Claude Opus 5 agent from doing extra work**

This note covers an agent built on the Claude Agent SDK with a custom system prompt, running Claude Opus 5. Unneeded work can enter in three ways.

**Over-verification.** Claude Opus 5 verifies its output on its own initiative. The design therefore omits instructions such as "use a subagent to verify" and drops older harness stages that ran verification separately. Quality is unaffected, and fewer tokens are wasted.

**Scope growth.** The model may add unrequested steps or reinterpret an assignment. For narrow tasks, the prompt tells it to deliver the request at its intended scope, decide routine matters itself, and ask only when competing readings would produce materially different work. If the request looks mistaken or a better approach exists, it says so in a sentence and proceeds as asked. It completes everything requested and avoids actions clearly beyond that.

**Excess delegation.** Subagents are helper agents launched by the main model, and Claude Opus 5 uses them more readily than prior models. They suit sizeable, independent tracks, while small tasks only become slower and costlier. Either prompt guidance or deterministic caps can control this. Claude Code contributes its own delegation instruction on Claude Opus 5 only with the `claude_code` system prompt preset, so this custom prompt must carry one, as would a setup with no system prompt. Ours reserves delegation for large, independent, parallelizable jobs such as a wide multi-file investigation. It forbids delegating work that takes a handful of tool calls or checking the model's own work, and it prefers one subagent to several when one is enough.